**Transition from Standard and Premium to the single Enterprise seat**

The single Enterprise seat model is the usage-based model that replaces legacy seat-based Claude Enterprise plans. An organization with Standard and Premium seats transitions to it at its next contract renewal. The Enterprise seat is priced per user per month, billed annually, and includes Claude on web, desktop, and mobile as well as Claude Code. To migrate before renewal, the organization reaches out to its Anthropic Contact or Anthropic's Sales team. Spend limits in Organization settings > Usage should be reviewed before the move, because afterward they count all usage.